An older script may still invite members to a Claude Console organization with an API key after January 7, 2027, even though API keys are now blocked from such sensitive actions by default. A likely reason is that Anthropic preserved existing scripts: for most organizations whose keys had lately taken sensitive actions, it enabled an exception. That exception gives API keys the ability to manage admins as well, which is why you should ask an admin to review it. It is the setting that lets API keys perform sensitive actions.